**Our security reviewer asked whether the safeguards feature we want to resell has its own dedicated endpoint or a generally available tier somewhere. What should I tell her?**

If she means Enterprise Frontier Safeguards (EFS), which lets your eligible customers use supported Claude models with their safety data in a bucket that you or they hold, tell her that customer traffic runs over the Messages API. That is the one API listed for the feature on the Claude API, Amazon Bedrock (bedrock-runtime), Claude Platform on AWS, and both the Anthropic managed and Google managed versions of Claude Models on Google Cloud. All five platforms carry the same status: beta. Your company also needs Anthropic's approval before it can offer EFS to customers.